Both of a developmental biologist's datasets are cleaned, one for gene expression and one for chromatin accessibility, and she now has to hand them to a model together. The `analyze_multiome` pipeline in the scvi-tools skill's MultiVI reference, from the bio-research plugin, combines them into a MuData object, a container with one AnnData per modality, then registers and trains:

```python
mdata = md.MuData({"rna": adata_rna, "atac": adata_atac})

scvi.model.MULTIVI.setup_mudata(
    mdata,
    rna_layer="counts",
    atac_layer="counts",
    batch_key=batch_key,
    modalities={"rna_layer": "rna", "batch_key": "rna", "atac_layer": "atac"}
)

model = scvi.model.MULTIVI(mdata, n_latent=n_latent)
model.train(max_epochs=max_epochs, early_stopping=True)
```

Both modalities use their `counts` layer. The `modalities` dictionary maps the RNA layer and the batch key to `rna` and the ATAC layer to `atac`. Training runs with early stopping, and the function's defaults are 20 latent dimensions and a maximum of 300 epochs.